Site Feasibility is the parcel-level evaluation feature of Maryland Community Compass, the State of Maryland's free neighborhood development platform. It works across hundreds of federal, state, and local datasets. Those include property records, environmental cleanup sites, historic register listings, conservation easements, green infrastructure, and Baltimore City Vacant Building Notices. It also covers overlays for Maryland's place-based programs, among them Opportunity Zone, Enterprise Zone, and Sustainable Community.